**Does the button's logo require a Content Security Policy entry?**

A developer reviewing a Content Security Policy before adding "Log in with Claude" has no Anthropic host to add for the logo. The image is drawn by SVG written directly in the HTML, inside the link itself. That link is `<a class="claude-button">`, the Claude button of Claude Platform OAuth, a prerelease Beta Service, and it goes wherever the button is meant to show.

```html
<a class="claude-button" href="/auth/claude">
  <svg xmlns="http://www.w3.org/2000/svg" viewBox="0 0 24 24" width="20" height="20" aria-hidden="true">
    <!-- logo path, omitted here -->
  </svg>
  Log in with Claude
</a>
```